When its agent stops, a car-rental back office must choose between paging a branch manager and closing the ticket. The first version guessed from the agent's last sentence and often guessed wrong.

Claude Managed Agents with async tools (beta, header `managed-agents-2026-04-01`) gives the answer in the idle thread's stop reason. `requires_action` means that a call waits on you and nothing else can continue without an answer. The `stop_reason.event_ids` array then names every call waiting at that moment, which is the manager's to-do list.

`end_turn` means that the agent is waiting with no script open and nothing left to read, or that you interrupted it. Since an interrupt produces the same reason, the app should remember whether it sent one before closing the ticket. A thread can also go idle after a stop such as the budget, so the code needs a third branch.